During a maintenance window, an engineer at a ticketing company edits a Secret and stops parts of a Kubernetes deployment, then finds the old value back and the pods running again. He is trying to replace the sample server API key on self-hosted Claude Managed Agents, and Argo CD manages the cluster.

A tool like Argo CD with automated sync can revert manual changes and restart whatever was stopped. The key replacement involves both: setting `CMA_SERVER__API_KEY` in the `cma-server-keys` Secret and scaling the server's Deployment to zero. He should disable automated sync before he begins. Two conditions must hold before he turns it back on: everything is running again, and the configuration that the tool syncs from matches what he actually deployed.